**How Stagehand works: the `browse` command and snapshot workflow**

Under the hood, the Stagehand plugin for Claude Code uses a CLI-based (command-line) command named `browse`. It follows a structured snapshot workflow with four steps:

1. Open a URL.
2. Capture the accessibility tree to get element references.
3. Interact with those elements.
4. Verify the results.

The element references obtained in the second step identify the parts of the page that the third step acts on.